**How to ask Claude about your Elfcare test results**

These steps are for someone with an Elfcare account who wants to explore their test results by asking Claude questions. The route is the Elfcare plugin, which appears among the plugins in the Claude marketplace.

1. **Find the plugin.** Open claude.com/marketplace/plugins/elfcare and select "Add to Claude". The link opens in a new tab.

2. **Connect your account and give consent.** The plugin works through your Elfcare account, and it needs your consent before it has access. That access is read-only: it is for viewing your results, not for editing them.

3. **Ask about your published results.** The Elfcare listing describes the plugin's scope as your published health results, and names several kinds that are included. Each can be the subject of a question:
   - Doctor summary: "What does my doctor summary say?"
   - Biomarkers: "Which biomarkers are in my results?"
   - Imaging results: "Walk me through my imaging results."
   - Body composition data: "What does my body composition data show?"
   - Trends over time: "How have my results changed over time?"

4. **Know the tool names.** The plugin supplies Claude with tools, the named operations through which it works with your Elfcare account. There are four: `get_results`, `get_marker_info`, `get_marker_history` and `get_image`.